**Q: There's a red "Auto-update failed · Run claude doctor" line at the bottom of my Claude Code session. I assume `claude doctor` will tell me why?**

It won't give you the cause. The red footer line means Claude Code attempted a background update of itself and the new version didn't install. You're free to ignore it and continue your session. If you run `claude doctor`, its `Last update attempt: failed (install_failed)` line shows a date and nothing about the reason. The more useful command is `claude update`, run in your shell, which either completes the update or shows why it failed. When that install fails as well, use the error `claude update` prints to look up the matching fix.